If App Attest stops working in a workspace, Claude Managed Agents dreams no longer run there, and some agent sessions that were already under way have halted along with new ones, a single setting can explain all three. App Attest and dreams are unavailable in any workspace with this setting off, while sessions can stop depending on how the workspace is configured. The setting is Anthropic Human Review, under which approved Anthropic reviewers can examine the findings of automated safety monitoring.